A customer-managed key is the only optional item among the planning choices for Enterprise Frontier Safeguards (EFS, in beta) on Claude Platform, alongside getting access and using customer-owned storage. Attaching one is permanent. The step can also permanently turn on Access Transparency, which records Anthropic personnel access to the data it covers, and it turns off some features.